**`agent` has identical shapes on sessions and deployments**

`agent` is required on both CreateSession and CreateDeployment in Claude Managed Agents (beta, header `managed-agents-2026-04-01`), and both requests accept the same three shapes:

- a string ID such as `"agent_abc123"`, shorthand for the latest version;
- `{type: "agent", id, version}`, for a specific version;
- `{type: "agent_with_overrides", id, version?, ...}`, for session-local overrides of `model`, `system`, `tools`, `mcp_servers` or `skills`.